The Connector Placeholder Convention in the `/alts-brief` skill of Anthropic's Claude for Financial Advisors plugin applies when iCapital, Addepar and CAIS all return `NOT CONNECTED`. Claude is to say: "This is where I'd make a call out to [platform] to pull [client]'s alts positions once that connector is available." It then offers a fallback, uploading a PDF/CSV statement or export or pasting position details, and writes the brief without waiting. The position table holds one row of "— pending [source]" cells, each flag names what it is missing, and questions go in the close after the file exists.